Typing the install command from memory, a developer adding Claude to a Go ski-resort snow report stops at the repository name and wonders whether anything follows it. Something does: the module path of the Claude API Go SDK ends in `/v2`, and the full path is `github.com/anthropics/anthropic-sdk-go/v2`.

The module is added to the project with:

```bash
go get github.com/anthropics/anthropic-sdk-go/v2
```

The suffix also appears in the imports. The main path provides the package called `anthropic`, and client options live in a subpackage named `option` beneath it:

```go
import (
    "github.com/anthropics/anthropic-sdk-go/v2"
    "github.com/anthropics/anthropic-sdk-go/v2/option"
)
```

Although the first path finishes with `v2`, code refers to the package as `anthropic`, as in `anthropic.NewClient()`. The snow-report service needs the second import only if it passes client options, for example `option.WithAPIKey` or `option.WithHeader`.